**Deciding when a reply is safe to parse**

Reviewing a teammate's pull request, Jonas sees code that rejects a few known bad outcomes and passes every other Claude reply on to the warehouse's order system. He asks which outcome actually proves that the JSON is complete.

The app uses structured outputs, the Claude API feature that sends a JSON schema in `output_config`. Each response carries `stop_reason`, which tells why Claude stopped. Only `end_turn` means that Claude finished the reply and the JSON can be used.

Three other values have their own remedies: `max_tokens` calls for a retry with a higher limit, `refusal` for a person, and `schema_enforcement_failed` for one retry or a person. Any value beyond those four means that Claude stopped for another reason, and the JSON should not be used. Jonas therefore asks for the check to be reversed, so that it accepts `end_turn` alone.